**Q: Say the analysis turns up a pile of gaps. How does the privacy-legal reg-gap-analysis skill decide what comes first?**

The reg-gap-analysis skill, in the privacy-legal plugin of Anthropic's claude-for-legal repository, holds that not every gap is equal, and it sorts gaps by three criteria.

The first is a hard deadline with teeth, which means an effective date plus active enforcement plus real penalties. The second is the effort-to-impact ratio: a policy language update is cheap, and a product rebuild is not. The third is what the company has already half-done. The skill's example is that if a company is 80% there for GDPR, the state law delta (the remaining difference) may be small.